Discernment is the AI Fluency Framework's competency of evaluating AI outputs and behaviors. It requires thoughtful and critical evaluation of outputs so that a person can work within the constraints of the AI system. Claude Academy's course "AI Fluency: Framework and Foundations" teaches Discernment as one of four core competencies, called the 4Ds; the others are Delegation, Description, and Diligence.